# Questions and answers: operating the Claude Tag gateway sample

**How is `anthropics/claude-tag-wif-gateway-sample` run in a container?**
Copy `config.example.yaml` to `config.yaml`, edit in real values, then build and run the image. The config is mounted read-only, and downstream credentials arrive as environment variables through `-e`.

```bash
docker build -t claude-tag-gateway-sample .
docker run -p 8000:8000 \
  -v "$PWD/config.yaml:/app/config.yaml:ro" \
  -e EXAMPLE_API_TOKEN=... \
  claude-tag-gateway-sample
```

Without Docker, install `requirements-dev.txt` into a virtual environment and run `python -m uvicorn gateway.main:create_app --factory --port 8000`.

**What happens when the gateway's address is registered?**
The console runs a connection check, which an admin may skip only with a recorded reason. Either way, the address must be `https://` plus a lowercase host on the standard port, without a path, query string or trailing slash.

**Which mapping should the config use?**
The config maps verified token claims to a principal in your system. Exact match on the token subject is preferred. An organization-wide mapping by subject prefix is optional, and a mapping based on `slack_channel_id` appears as an alternative.

**Where does an agent's subject come from?**
Read it from the log after the agent's first request. Each authorization decision produces one JSON line with the verified subject, and the token never appears. Copy a subject into the config only when it starts with your organization's Subject prefix.

**What does the root route confirm?**
`GET /` and `POST /` act as a readiness probe, confirming only that the token is valid and maps to a principal.

**How does an agent find out what is available?**
It can call `GET /list-services` at runtime, which the README describes as one useful pattern for making a gateway discoverable to the model.